Without skills, "you're kind of guessing on how to use the MCP effectively," according to Zain Lakhani, who gave this as the reason his company found skills really important. He is Chief AI Officer at Pendo, maker of the Novus product for detecting and fixing usability issues. Among Pendo's customers who use the MCP and skills, Lakhani said, more than 90% do so in one place: Claude Code.